**Q: I'm on the Free plan. Am I right that I can still sign in to mgdb?**

Yes, the Free plan is supported. The mgdb plugin, a metagenomic protein database in the Claude marketplace, accepts a Claude account on a Free, Pro, Max, Ultra, Team or Enterprise plan. Keep two conditions in mind: mgdb is in beta, and hourly limits apply. Plan alone doesn't settle it, either, because some accounts are refused, among them Claude Console accounts, K-12 schools, Claude for Teachers accounts and organizations with special data-handling terms. If you plan to use it in Claude Code, add it on claude.ai first.